Deleted pages never leave the search index that Kwame keeps for his documentation agent. His handler receives file notifications and compares the kind of change to `"delete"`, a branch that never runs.

He is using the `FileChanged` hook of the TypeScript Claude Agent SDK, and the fix is the spelling of the value. `FileChangedHookInput` carries a `file_path` string and an `event` that is `"change"`, `"add"` or `"unlink"`. No `"delete"` value exists in the type, so the branch he needs is `"unlink"`.

```typescript
function indexAction(input: FileChangedHookInput) {
  switch (input.event) {
    case "add":
    case "change":
      return `reindex ${input.file_path}`;
    case "unlink":
      return `drop ${input.file_path}`;
  }
}
```

The `event` field is separate from `hook_event_name`, which is always `"FileChanged"` on this input. Both `file_path` and `event` are required.